**Saving a Claude Code session launched from within another one**

Suppose you start an interactive Claude Code session from inside a Claude Code session that is already running, and you want the inner one stored the normal way, prompt history included. The environment variable for that case is `CLAUDE_CODE_FORCE_SESSION_PERSISTENCE`, and `1` is the value that forces the usual saving behavior.

```json
{
  "env": {
    "CLAUDE_CODE_FORCE_SESSION_PERSISTENCE": "1"
  }
}
```